At a mountaintop observatory, the observing-log assistant can call out to the Claude API, but SPIRE's OIDC Discovery Provider accepts no inbound internet traffic. The developer assumes that registering an address Anthropic cannot open is pointless.

With Workload Identity Federation's `inline` mode, the address still matters. The federation issuer keeps its `issuer_url`, and Anthropic only compares it against the `iss` claim of the JWT-SVID, SPIRE's signed identity token. Anthropic never attempts to reach it.

The verification keys come from the developer, who fetches them from a host that can reach the provider:

```bash
curl https://oidc-discovery.prod.example.com/keys
```

The contents of the returned `keys` array go into `"jwks": {"type": "inline", "keys": [...]}` on the issuer. That list needs an update at each SPIRE key rotation, and superseded keys must be removed once their tokens expire, since a stale inline key remains trusted indefinitely.